A user leaving a fitness app writes, "delete my account and send me my data first." Elena, the paralegal who triages these messages, has to decide whether she is looking at one job or two.

The dsar-response skill, part of the privacy-legal plugin in Anthropic's claude-for-legal repository, uses this same sentence as its example of a combined request. It invokes two rights: deletion, which removes the person's data subject to exemptions, and portability, which gives the person their data in machine-readable format. The skill tells Claude to handle such a combination as two linked requests. Because the skill calls for identifying the applicable law and citing the controlling rule for each invoked right, Elena gets deletion and portability each researched, while the two stay connected in one response effort.